The **Project coordinator** setting turns Claude Code Projects (public beta) off for a Team or Enterprise organization, but threads that are already running aren't interrupted. A thread is the session Claude starts for a task, and members have to stop running ones themselves. For cloud threads, they pause their projects and resume them after the setting is back on. For threads on their own computer, they quit whichever program they connected the folder with, either the desktop app or `claude remote-control`.